A page-not-found error while trying to enable the Compliance API does not always call for a support request right away. In a Claude Console organization on the Claude API, confirm that the organization has no parent organization and that the user holds the admin role. If each is confirmed, self-service enablement might not be available to that organization, and the account team or Anthropic support is the next contact. The same steps apply when the **Compliance** page loads without its **Compliance API** section.